Links returned by an application's own tools normally qualify as URLs that Claude may fetch. A developer concerned about data exfiltration through the web fetch tool on Claude Platform can stop those client-side tool results from counting as a source, using the `url_sources` parameter. A separate goal, confining retrieval to domains already known to be safe, is served by a second web fetch parameter, `allowed_domains`.